Public channels, company-wide lists, vendors, counterparty or opposing counsel, and clients (in the case of work product) all waive privilege protection, according to a skill in Anthropic's claude-for-legal GitHub repository. For that reason, when a user names where a contract summary is headed, whether a channel, a distribution list, a counterparty or "everyone", Claude is told to ask if that destination sits inside the privilege circle. This step is the destination check of the commercial-legal plugin's stakeholder-summary skill.